Two colleagues at a map publisher compare screens. Both have the Create session dialog box open in the Claude Console to build a Claude Managed Agents session, yet only one finds the company's private gazetteer link in the **Select a server** dropdown menu. The link is an MCP tunnel, the research-preview Claude Platform route to MCP servers in a private network, and tunnels sit at the top of that list.

The menu offers a tunnel only when it belongs to the selected workspace and has an active CA certificate. A missing tunnel therefore fails one of those two tests. Because the first colleague sees this tunnel, its certificate is active, so the second should switch the sidebar's workspace picker to the workspace that holds it. Had neither seen it there, the fix would be registering a CA certificate in the tunnel's **Certificates** section.